A travel-planning chat app only sometimes runs a slow fare search across many routes. To keep requests lean, its developer inserts the pausing tool into the tool list at the moment a long search begins. The prompt cache is invalidated on exactly that request.

The app uses async tools on the Messages API (Claude Opus 4.8 and newer), where a slow call is first answered as running and completed later. The wait tool is what Claude calls to pause for such a result. Introducing it partway through a conversation changes `tools`. That change invalidates the prompt cache, and it can also affect earlier thinking blocks.

The fix is to include the entry from the conversation's first request, even before any slow search, and keep it on every later request that sends `tools`:

```json
{ "type": "wait_20261101", "name": "wait", "max_wait_seconds": 600 }
```